**Q: We already have a job runner for nightly tasks. What's the recommended way to operate the commerce-agents morning digest on it, including secrets and retries?**

Your existing runner will do. The scheduled-digest README in Anthropic's commerce-agents repository advises running `run_morning_digest.py`, the unattended merchant digest script, from any job runner on the store's morning schedule. Supply the credential (`ANTHROPIC_API_KEY` or `ANTHROPIC_AUTH_TOKEN`) from the runner's secret store.

Run the script with `--out` and keep the resulting JSON file as the job's artifact:

```bash
python merchant-agent/managed-agents/scheduled-digest/run_morning_digest.py --out digest.json
```

For retries, the README says to let the exit status drive them. The script exits with 2 when no credential worked and with 1 for any other failure.